A holdout set, meaning data that is set aside and that the agents can't access, and multiple-testing controls both figure in signal scoring when quant firms run their research loop with agents. They are used by the evaluator agent, which rates every signal against the firm's criteria, as Anthropic's guide "The AI Investment Firm" describes the loop.